Out of habit, a developer at a laundromat-payments startup wrapped the call that fetches Claude's repositories in a loop that asks for the next page, then cached the result keyed by repository name.

The loop is unnecessary and the cache is fragile. Get Bundle Repositories, part of the Claude Tag API (beta header `experimental-claude-tag-2026-10-21`, Claude Enterprise organizations only), returns everything in one response with no pagination. That response holds both lists of a Bundle, the object that grants Claude its access: write access in `repositories` and read-only access in `read_only_repositories`.

Each list arrives sorted by Unicode code point, ignoring case. Entries carry the names GitHub has at the moment of the request. If someone renames a repository or a GitHub organization, the next read shows a different string for the same access, and a cache keyed by name goes stale.